**I've always deleted daemon.lock by hand whenever it was left over from a dead process, because otherwise Claude Code background sessions wouldn't start. Is that habit still necessary?**

Not when Claude Code can prove that the process which wrote the lock is gone. In that case it replaces `daemon.lock` without your help, and the background service that hosts background sessions isn't blocked. Your habit fits versions before v2.1.257, where such a lock stopped every start until the file was deleted.

One case still calls for manual removal. On Windows, if the lock names a process Claude Code can neither signal nor prove is gone, every start fails with `nothing on stderr` and exit code 1. Delete `~/.claude/daemon.lock` then, and retry.